Wen, a customer success engineer, suspects that one bug is concentrated in a narrow slice of traffic, and she wants to confirm it and leave a note for the developers. According to the `sentry-api` skill reference in Anthropic's claude-tag-plugins repository, Sentry offers several sub-paths under `/api/0/organizations/{org}/issues/{issue_id}/` that help.

`tags/` returns the issue's tag keys with counts, so Wen starts there. `tags/{key}/` gives the top values for one tag, and `tags/{key}/values/` gives all values, paginated. `hashes/` returns the grouping hashes, which are used for un-merging an issue. `comments/` holds notes and accepts both GET and POST.

Once the top values confirm her suspicion, Wen posts a note with a body that has a single `text` field:

```
POST /api/0/organizations/{org}/issues/{issue_id}/comments/
{"text": "..."}
```